**A `computer_20251124` entry and its toolset equivalent**

The `computer_20251124` entry in `tools` declares the earlier, beta computer use tool for Claude, along with the display it controls:

```json
{"type": "computer_20251124", "name": "computer", "display_width_px": 1024, "display_height_px": 768, "display_number": 1}
```

Its equivalent under the newer toolset is much shorter:

```json
{"type": "computer_toolset_20260801", "configs": {"zoom": {"enabled": false}}}
```

The `configs` object switches zoom off to match the old entry, which never set `enable_zoom`. Nothing else carries over. `computer_toolset_20260801` rejects `name`, `display_width_px`, `display_height_px`, `display_number` and `enable_zoom`, so each one has to be deleted wherever it appears.